**Why a Claude app login doesn't protect your tools**

Suppose a company hosts an MCP server at a public URL so that staff can book meeting rooms by asking Claude. All staff sign in to the Claude app, yet the booking tools remain open: a stranger who discovers the URL can write a script that calls them directly, bypassing Claude entirely. To close that gap, the developers must add a sign-in step to the MCP server itself. The formal term for this step is authentication, and it has to be chosen before the server goes live at its public URL.